A server-sent `notifications/cancelled` has exactly one use in the Model Context Protocol (MCP) 2026-07-28 specification: it ends a subscription stream. When an MCP server tears down the stream that belongs to a `subscriptions/listen` request, it MUST send `notifications/cancelled` referencing the ID of that `subscriptions/listen` request. The specification also sets the limit in the other direction: servers MUST NOT send this notification for any other purpose.